**If I set a Managed Agents cloud environment to `limited` and nothing else, does my agent lose its attached repo? And what does a blocked request look like?**

The repo stays usable. In Claude Managed Agents (beta), `limited` networking with no additional fields allows zero hosts, but resources you attach to the session remain available: files, memory stores and GitHub repositories.

When the sandbox sends a request on port 80 or 443 and it is refused because the host isn't allowed, the response is a 403, and that response names the host that was blocked. If the agent does need that host, add it to `allowed_hosts` in the environment's `networking` settings.